A security analyst who wrote code only occasionally heard that a Claude plugin for CrowdStrike Falcon apps came with ten specialized skills. She doubted she could tell which one applied to a given request, such as a workflow versus a serverless function, and feared picking wrong.

The CrowdStrike Falcon Foundry plugin makes that choice through a component called the skill router. The router detects when a request has Foundry-related intent and loads the right skill. The timing matters: the skill is loaded before Claude starts working, so it is in place from the beginning of the task. In practice she describes what she wants built for her Falcon Foundry app in ordinary language, and the router handles selecting the skill.